Product people, engineers and makers who want to get more done with AI, without giving up ownership of what they create, have a dedicated course on Claude Academy. It teaches practical AI collaboration with the goal of greater impact and efficiency, and it treats the whole path from a customer problem to a shipped solution as something the builder still owns. The course is called AI Fluency for Builders.